**Can `suggest_time` be wrong about a free day?**

It can. The chain-seams guide in Anthropic's Small Business plugin warns that `suggest_time`, a scheduling tool that suggests open times, can return a day as available even though that day has a real conflict on it. The danger the guide describes is what happens next. Anything that takes the tool's answer at face value would propose a slot, or book one, directly over a meeting that already exists. Nothing would alert the business owner at that point, and the owner would learn of the problem only after having double-booked themselves.